**Our workers sit behind a strict egress firewall. If they federate through Okta to the Claude API, is opening `api.anthropic.com` enough?**

No, the workload needs two destinations: Okta's `/v1/token` endpoint and `api.anthropic.com`. Workload Identity Federation with Okta uses both in sequence.

First, the workload authenticates to Okta as a service application and requests a token with the OAuth 2.0 `client_credentials` grant. Okta answers with a signed JSON Web Token (JWT). Second, the workload exchanges that JWT with Anthropic and receives a short-lived access token for the Claude API.

Okta differs here from AWS, Google Cloud and Kubernetes, which make a token available inside the runtime through a projected file or local metadata endpoint. With Okta, your workload calls the token endpoint of a custom authorization server itself.